The save-time lockout check for the IP allowlist (beta) has a narrow scope. In a Claude Platform or Claude Enterprise organization, the settings page tests one thing when you save: whether your current address is on the list. Servers, teammates, and the address you might connect from tomorrow are outside the check. List every network beforehand, including data centers, CI systems, offices, VPNs, proxies, and the workers of any self-hosted sandboxes.